**Which key looks up a partly written agent message?**

A status panel that mirrors an agent's reply needs everything written up to now, not just the newest piece. On a Claude Managed Agents stream in Go, opened with `"agent.message"` in `EventDeltas`, the lookup key is the `EventID` field of the incoming `event_delta`. Passing it to `acc.AgentMessageText`, a method of the beta Go SDK type `anthropic.BetaManagedAgentsEventAccumulator`, yields the message text so far.

```go
var acc anthropic.BetaManagedAgentsEventAccumulator

// inside the stream loop
event := stream.Current()
acc.Accumulate(event) // called on every event
// on an event_delta:
fmt.Print(acc.AgentMessageText(event.EventID))
```